A blogger's research tool collects articles as plain strings. Its developer wants Claude to point back to the passages it used, and he has been planning to convert every article into a PDF first because he believes source references only work with that format.

The conversion is unnecessary. Citations in the Claude API, which let Claude show where in a provided document each piece of information comes from, are not limited to PDFs and also work with plain text. In Python, with the article stored in `article_text`, the document block is:

```python
{
    "type": "document",
    "source": {
        "type": "text",
        "media_type": "text/plain",
        "data": article_text,
    },
    "title": "earth_article",
    "citations": { "enabled": True }
}
```

The `source` type is `text` and the media type is `text/plain`, while `title` and `citations` are added just as they are for a PDF.